A hardware store owner watches one line of furnace filters sell faster than usual for a week and wonders whether to buy a lot more. The inventory-planner skill in Anthropic's small-business plugin (GitHub repository anthropics/knowledge-work-plugins) answers by ignoring the hot week when it sizes the order. Reorder quantities are based on `sizing_velocity`, the 28-day rate, meaning units sold in the last 28 days divided by 28. The 7-day rate is never used for quantity, because sizing two months of stock off a one-week spike buries cash.

```
target    = (60 + lead_time_days) × sizing_velocity
order_qty = target − stock_on_hand − units_on_order
```

With filters selling 4.1 a day over 28 days and a 3-day lead time, the target is 63 × 4.1, or 258 units. Subtracting 38 on hand and none inbound leaves 220, before pack rounding.